**Q: I want to narrow a TRES Finance rollup rule by counterparty. What constraints does the server put on the sender and recipient filters?**

Two kinds apply to rollup rules, which consolidate repetitive sub-transactions into one entry per interval. The first concerns direction: the TRES Finance server accepts `senderIdentifier` only on INFLOW (incoming) rules and `recipientIdentifier` only on OUTFLOW (outgoing) rules. On an outflow the sender is always your own wallet, and vice versa.

The second is mutual exclusion. `senderIdentifier` cannot be combined with `originalSenderPrefix`, and `recipientIdentifier` cannot be combined with `originalRecipientPrefix`. The tres-rollup-rules skill in the TRES Finance plugin for Claude Code tells Claude never to propose a rule that breaks these server checks.